An agricultural co-op is moving its crop-advice app to a different cloud and has not yet chosen which. One requirement is fixed: Claude must still be able to call the tools on a remote soil-data server without the team building its own client for it.

That capability is the MCP connector, which reaches remote Model Context Protocol (MCP) servers straight from the Messages API. It is offered on four platforms:

- Claude API
- Claude Platform on AWS
- Claude Models on Google Cloud (Anthropic managed)
- Microsoft Foundry

The status is beta on every one of the four. The co-op can shortlist from these, paired with a model that the connector supports, such as `claude-sonnet-5-5`. The soil-data server also has to be publicly exposed through HTTP.